A tabletop campaign generator has an agent revise adventure modules until they meet a checklist. Its developer, writing an end-of-month cleanup script, assumes that each run's conversation vanishes when the work finishes, so the script ignores those conversations.

That assumption does not hold for Claude Managed Agents (beta). Sessions are stateful resources, including sessions that run outcomes, where an agent iterates against a rubric scored by a grader. A session's transcript persists until you delete it. Finishing an outcome does not remove the transcript, so the cleanup script has to delete what the developer no longer wants kept.

The feature is also not eligible for zero data retention (ZDR). There is one exception: self-hosted Managed Agents under Legacy ZDR.